Anthropic's Guidelines for Organizations Serving Minors apply to organizations that give minors the ability to interact directly with products incorporating Anthropic's API(s). Such an organization should implement safeguards in three areas. The first is additional technical measures tailored to the product's use case. The second is regulatory compliance with applicable child safety and data privacy rules. The third is disclosure requirements, under which users are told that they are interacting with an AI system.